An ordinary join through the Zoom Meeting SDK works without authenticating as a Zoom user, but some cases call for more. A bot may face a meeting set to "Only Authenticated Users Can Join", may need to start a meeting as host in the host's absence, or may have its profile picture changed to match a user. For each, the Zoom plugin for Claude says a ZAK token (Zoom Access Key) is required, and starting as host specifically uses the host's own ZAK.